**Aren't "above your cost limit" and "out of budget" the same excuse? Both mean too expensive.**

They refer to two different amounts of money, so the options table of a measured Claude API latency search lists them as separate reasons for "not tried". That search weighs many changes on an eval, and two decisions go with its plan. One is the cost limit per task, which matters because the plan includes paid levers. "Above your cost limit" points to that figure and shows the lever's price. The other is the budget for measuring, set in dollars and time, which pays for the search itself. "Out of budget" points to that one. A budget for measuring is not a cost limit per task, so approving the first does not settle the second.